# Worked example: two users, one migrated project each

A company is moving Claude Desktop from Amazon Bedrock, a setup called Claude (third-party), to Claude Enterprise. Its Anthropic account team has confirmed that memory migration, which Anthropic enables separately per organization, is on. IT has deployed `importThirdPartyHistoryIntoOrgUUID`, the key without which the word-for-word memory copy doesn't run on a computer. That deployment was the company's only approval, and Claude asks neither user. **Chat and Cowork unified** is on for both users, so Claude Desktop can move their migrated projects to their Claude accounts, beginning soon after each first opens Claude Enterprise.

**Priya has her memory setting on in Claude Enterprise and runs Claude Desktop 6.6395.0.** Before moving her project, Claude Desktop waits for the memory copy to run, for at most 30 days. The project then goes to her Claude account along with its memory, copied notes included. Later versions behave the same way.

**Marcus has his memory setting off.** His project moves to his account with no memory attached, and the memory remains in Claude Enterprise on his computer. It can still join the project if all of these hold:

- Anthropic has turned on the later upload for the company.
- His computer runs Claude Desktop 7.37095.0 or later.
- Memory is now on for him.
- He has neither shared nor archived the project since it moved.

If Marcus shares the project before turning memory on, Claude Desktop doesn't add the memory.

**Limit of the example.** These outcomes differ in a HIPAA-ready organization, where a migrated project's memory doesn't go to the user's Claude account under either memory setting.